**How do I hand data back to Claude's paused script?**

*Claude's code called my database tool. Which ID goes in my reply: the `toolu_` one or the `srvtoolu_` one?*

Use the `toolu_` ID, which is the `id` of the `tool_use` block. In programmatic tool calling on the Claude API (code execution tool `code_execution_20260120` or later), you answer with a `user` message holding a `tool_result` block:

```json
{
  "role": "user",
  "content": [
    {
      "type": "tool_result",
      "tool_use_id": "toolu_abc123",
      "content": "[{\"customer_id\": \"C1\", \"revenue\": 45000, \"orders\": 23}]"
    }
  ]
}
```

The `content` carries the result, here a JSON string of rows, and it is passed to the running code. While programmatic calls are pending, this message may hold only `tool_result` blocks, and the request needs the `container` ID and the same `tools` array.